Channel memory, Claude Tag's store of instructions for a channel, can hold routing rules for recurring requests. When the same kind of request keeps coming into a help channel, the owner can add who handles it and how to treat duplicates. Claude then applies that instruction to every later request in the channel. Claude Tag is Anthropic's product that adds Claude to a channel as @Claude.